A data team's administrator works with the `gcloud` command line every day. She wants to recolor a Claude workspace on Google Cloud (Anthropic managed) and is unsure what to put in the authorization line, because a colleague's snippet uses `$ANTHROPIC_API_KEY`.

That snippet matches the `api.anthropic.com` example. The Update Workspace example for Google Cloud (Anthropic managed) instead authenticates with a Google application-default access token, which `gcloud auth application-default print-access-token` prints. The shell runs that command inside `$(...)` and places its output after `Bearer`:

```bash
curl https://claude.googleapis.com/v1/projects/$ANTHROPIC_GOOGLE_CLOUD_PROJECT/locations/global/claudeOrganization/invoke/v1/organizations/workspaces/$WORKSPACE_ID \
    -H 'Content-Type: application/json' \
    -H 'anthropic-version: 2026-10-21' \
    -H "Authorization: Bearer $(gcloud auth application-default print-access-token)" \
    -d '{"display_color": "#6C5BB9"}'
```

The header name and the `Bearer` scheme look the same as on the Claude API, and only the token's origin differs. The `display_color` value is the hex color code that represents the Workspace in the Anthropic Console.